# Worked example: trading approvals for visibility in Claude Code

Dana opens Claude Code in a terminal. The new session has already settled four things: it is in auto mode (as interactive terminal and VS Code sessions are), it runs Claude Opus at medium effort (the default on most plans and providers), it chooses when to hand work to subagents, and it compacts the conversation as it lengthens. She normally changes none of them. They deserve attention only when a task takes more time, tokens or interruptions than it should, and then `/usage` in the session shows where the cost went.

Today she is learning an unfamiliar module and wants to look at every change first. She presses `Shift+Tab` to cycle to Manual mode. Starting with `claude --permission-mode manual` would have had the same result. Now most edits and commands wait for her.

An hour later, both drawbacks of Manual mode have appeared. She notices that somewhere after the tenth prompt she began accepting without reading, and when she left for coffee, Claude made no progress. She wants to stay in Manual but see fewer prompts, and she has two ways to do it.

1. When the typecheck command comes up again, she selects **Yes, and don't ask again**. Claude Code records the rule in `.claude/settings.local.json`. Like `~/.claude/settings.json`, that file affects only her.
2. She runs `/fewer-permission-prompts`. The command goes through her recent transcripts, picks out common read-only Bash and MCP calls, and adds them to an allowlist.

The second route writes to a different place: `.claude/settings.json`, the repo's settings file. If Dana commits that change, it applies to her teammates as well, so she reads the new allowlist before deciding whether to include it.